A newsletter editor drafts the headline "Salesforce says enterprise AI trust is solved" and wants to check it before sending. The headline overstates what Meir Amiel, Salesforce's President and Chief Trust and Infrastructure Officer, told Anthropic in an interview published on December 18, 2026.

Amiel was assessing automated review in Claude's Enterprise Frontier Safeguards, which he described as designed to be machine-only and ephemeral, with customer content analyzed in memory and not retained by the review system. He called that "meaningful progress toward the kind of architecture enterprises need: advancing safety while preserving customer privacy and control." He then qualified the praise: "There's still more work to do to meet the full trust expectations of some organizations, but this is an important step forward." An accurate headline would carry both halves of his judgment, the progress he credited and the work he said remains.